On the 24th of the month, a recruiting firm's résumé-summarizing app stops answering because the firm has used up the monthly amount it allowed the app. The developer's job queue retries every few minutes, and the firm asks when service returns.

The app bills the firm through Linked billing, a beta Claude Platform OAuth feature for the Claude API, and the amount is the app's spend cap. Refusals caused by that cap carry the error `linked_organization_spend_limit_reached`. They continue until 00:00 UTC on the first day of the next month, or until the customer raises or removes the cap, so retries alone won't clear them sooner. To resume earlier, an Admin or Billing member at the firm opens the Linked platforms page in the Claude Console, clicks the app, and clicks **Edit spend cap**. The change takes about a minute to apply.